A contractor building a tool to record a client's Zoom seminar locally needs the right credential for joining and finds several similar-looking addresses. The Zoom Meetings API issues these tokens through GET endpoints under `/webinars/{webinarId}/jointoken/`, one per purpose. The reference in the partner-built Zoom plugin, kept in Anthropic's knowledge-work-plugins repository, lists:

```
GET /webinars/{webinarId}/jointoken/live_streaming
GET /webinars/{webinarId}/jointoken/local_archiving
GET /webinars/{webinarId}/jointoken/local_recording
GET /webinars/{webinarId}/token
```

The contractor wants `local_recording`, which gets a join token for local recording (`webinarLocalRecordingJoinToken`). The `live_streaming` path gets a join token for live streaming, and `local_archiving` gets an archive token for local archiving. The last line falls outside the `jointoken` group: it is a separate operation, `webinarToken`, that gets the webinar's token. All four follow the base URL `https://api.zoom.us/v2`.